The `auth` attribute of `anthropic_beta_vault_credential`, the Anthropic Terraform provider's resource for a credential stored in a vault, carries the credential's authentication configuration. Its nested schema lists three optional configurations: `environment_variable`, `mcp_oauth` and `static_bearer`. The attribute itself is required on the resource. Using the `static_bearer` option looks like this, with a placeholder token and URL:

```terraform
auth = {
  static_bearer = {
    token_wo         = "bearer_exampletoken"
    token_wo_version = 1
    mcp_server_url   = "https://example-server.modelcontextprotocol.io/sse"
  }
}
```